# How to prepare a machine for Code Mode with agent teams and telemetry

Code Mode is an experimental Claude Code feature, off by default, in which Claude writes JavaScript that makes several tool calls in one step. These steps cover a developer who also runs agent teams and exports telemetry.

1. **Use the right installation.** Install the native build of Claude Code. On Windows, install Git for Windows as well.

2. **Work in a terminal.** Start an interactive `claude` session there. Code Mode doesn't work with the VS Code panel, the Desktop app, or cloud sessions.

3. **Match the version to your telemetry settings.** OpenTelemetry events and metrics require v2.1.329 or later, and so does running with feature-flag fetching off. Tracing requires v2.1.333 or later. Compare these with the output of `claude --version`.

4. **Set up agent teams.** Using Code Mode with agent teams on takes v2.1.326 or later. Keep the default in-process display mode if teammates should run in Code Mode, because teammates in split panes start without it.

5. **Check your sign-in route.** If you reach a cloud provider with an Enterprise Admin Console sign-in, the provider must be Google Cloud's Agent Platform, or Amazon Bedrock without the Mantle endpoint. Cloud providers also need v2.1.331 or later.

6. **Start the session.** On macOS, Linux, or WSL:

```bash
CLAUDE_CODE_EXPERIMENTAL_CODE_MODE=1 claude
```

As an example, a developer who uses agent teams, exports OpenTelemetry metrics, and connects to Agent Platform needs v2.1.331, since the cloud provider sets the highest minimum in that setup.